`response.content` goes back into the conversation whole in a manual loop over the beta browser toolset of the Anthropic SDKs. The loop appends it to `messages` as an `assistant` message, then handles the turn's calls and appends their answers. In Python:

```python
messages.append({"role": "assistant", "content": response.content})
# handle the turn's calls and fill results
messages.append({"role": "user", "content": results})
```

`results` is the list of `tool_result` blocks for the turn. Executed calls and skipped calls share that one list, which travels in a single `user` message.